**We run a very large Claude for Government tenant. Can one tenant usage key request really cover any number of organizations? Ours returns `too_many_organizations`.**

It can't. A request made with a tenant usage key, the beta key type that reads usage and estimated cost across organizations through the Analytics API, fails with a 400 error and the code `too_many_organizations` when it covers more than 500 organizations. Narrow the request by naming organizations in the `organization_ids[]` parameter. The two numbers differ: the error appears above 500 covered organizations, but `organization_ids[]` takes only up to 100 IDs. Any organization that you don't name is left out of the response without an error, so keep track of which ones each request includes.